**What can be changed safely, and what cannot**

When planning a long cached conversation on the Claude API, sort the expected changes into two groups. Adding or removing tools, revising system instructions, sending a one-turn reminder and adjusting `effort` can all be expressed so that the prompt cache survives, provided the model supports the relevant form. The second group offers no such rewording. Moving to another model always starts a new cache, since caches are scoped to one model, and a request on which the API drops a thinking block always alters the messages cache from that block on.